**Ruby upgrade planning: will runner compaction survive?**

*We set the client-side compaction option on the Claude tool runner in Ruby. Anything to fix before upgrading the SDK?*

Yes, that code has to migrate. The old client-side compaction option of the tool runner (beta) is gone from the Ruby and TypeScript releases that send API version `2026-10-21`, and from Python SDK 1.0.0.

Two ways to compact remain. Server-side compaction takes the beta `compact-2026-01-12` and a `compact_20260112` edit in `context_management`. On-demand compaction before the next turn takes the beta `compact-2026-09-04`, through `compact_before_next_turn()` in Python `anthropic` 1.7.0 and later or `compactBeforeNextTurn()` in `@anthropic-ai/sdk` 0.127.0 and later, on the models and platforms that support it.